**Glossary: frozen model, down-left, promotion, joint confirm**

Four terms describe the second half of an eval-driven search that lowers the cost of a Claude-powered app. They appear in the order in which the work happens. The search treats model tier and effort level as a grid, each combination being a cell; the incumbent is the current best configuration.

**Frozen model.** The model that has been fixed before prompt hillclimbing, the loop of editing a prompt and re-scoring it on the eval. Freezing comes first because a prompt win on one model does not carry to another, so a climb done earlier is wasted.

**Down-left re-probe.** One extra test after the prompt climb. The candidate is either the same model one effort notch lower, or the next tier down at the effort level that just passed. For example, a configuration that passed at medium effort could be tried at low. The test exists because a cleaned prompt can make a cheaper cell viable that failed before, so old verdicts on such cells no longer hold.

**Promotion.** The outcome when the re-probed cell passes and costs less than the incumbent: it takes over as the configuration to be confirmed. Any other result leaves the incumbent in place. The search is not re-opened, and the re-probe covers exactly one cell.

**Joint confirm.** The closing run, which re-samples effort around the chosen point at n>=3 and validates the full (model, prompt, effort) configuration. It follows the prompt climb and any promotion, and it uses held-out cases when they exist. Its three adoption gates, covering quality band, cost margin and mechanism, are registered before it fires. Its result is the number that gets reported.